**Q: My Zoom Windows Meeting SDK app only cares about one audio event, when someone's status changes. Can my C++ listener override just that callback and skip the rest?**

It can't. An audio listener subclasses `IMeetingAudioCtrlEvent`, the SDK's audio event interface, and has to implement all of that interface's pure virtual methods. The Zoom plugin's example class `AudioEventListener` spells out four overrides and marks with a comment that other required methods also need implementing, so these four are not the full set. The interface is declared in `meeting_audio_interface.h`.

```cpp
class AudioEventListener : public IMeetingAudioCtrlEvent {
public:
    void onUserAudioStatusChange(IList<IUserAudioStatus*>* lstAudioStatusChange) override;
    void onUserActiveAudioChange(IList<unsigned int>* plstActiveAudioUser) override;
    void onHostRequestStartAudio(IRequestStartAudioHandler* handler) override;
    void onMuteOnEntryStatusChange(bool bEnabled) override;
    // ... implement all other required methods
};
```